# How to Apply the 2025 Economic Index Findings to an AI Plan

In the survey conducted with Material for the 2026 State of AI Agents Report, 96% of respondents said they felt optimistic about the business impact of AI agents at their company. The report also reviews Anthropic's 2025 Economic Index, based on over 3.5 million anonymized Claude conversations, and those findings translate into planning steps.

**Step 1: Start with organizational readiness.** The report's strategic takeaway is that model capabilities and costs are not the largest obstacles to enterprise AI value. Readiness is, particularly data accessibility and context aggregation.

**Step 2: Keep compute-heavy work under consideration.** Detailed document analysis, multi-step research synthesis and complex code generation all demand more compute. The report says that they deliver outsized returns when done well.

**Step 3: Allow for the context that hard tasks need.** The Index found that complex tasks required disproportionately more context. Across tasks, a 1% longer input context was associated with a 0.38% gain in output quality and length, and the relationship was stable.

**Step 4: Make internal knowledge reachable.** The report argues that companies investing in opening their internal knowledge to AI systems will be better placed to capture value as models grow more capable.

**Step 5: Plan for use cases beyond the first ones.** Coding alone took over 50% of usage in lower-adoption countries, while high-adoption regions spread AI across science, education and business operations. The report observes that maturing organizations tend to diversify past their initial use cases and recommends planning for that.